# Comparison: How Claude Code 0.2 Carried Work Forward

Between April and May 2025, Claude Code gained several features for keeping long work coherent. They addressed different needs and are easy to confuse.

**Length of a conversation: automatic compaction.** Version 0.2.47 (April 2, 2025) introduced automatic conversation compaction, described as enabling infinite conversation length and toggled with `/config`. The same release brought Tab completion for file and folder names and Shift + Tab for toggling auto-accept of file edits. A quick way out of Auto-accept mode work followed in 0.2.70 (April 17, 2025), where pressing ESC once interrupted Claude immediately.

**Organization: the Todo list.** Version 0.2.93 (April 30, 2025) gave Claude access to a Todo list that helped it stay on track.

**Returning to a conversation: resume flags.** Also in 0.2.93, two commands let a user resume from where a conversation had left off:

```bash
claude --continue
claude --resume
```

These flags had a dependency. When version 0.2.100 (May 2, 2025) made db storage optional, an installation missing db support had `--continue` and `--resume` disabled.

**Saving a note: Memory.** Starting a message with `#` quickly added to Memory from version 0.2.54 (April 2, 2025).

**Loading files at startup: CLAUDE.md imports.** Version 0.2.107 (May 9, 2025) let a CLAUDE.md file pull in others. Adding `@path/to/file.md` to `./CLAUDE.md` loaded that file on launch.

A person whose conversation kept growing needed compaction, and a person coming back to an earlier conversation needed a resume flag. Someone who wanted a given file loaded at launch needed an import, while someone with a single remark to save could begin the message with `#`.